**`RequestInterface`, `$next`, `ResponseInterface`: the PHP middleware shape**

`fn (RequestInterface $request, callable $next): ResponseInterface` is the shape of a middleware in the Anthropic PHP SDK. Under Claude API version `2026-10-21`, one can restore `X-Api-Key` for a proxy:

```php
use Anthropic\Client;
use Psr\Http\Message\RequestInterface;
use Psr\Http\Message\ResponseInterface;

$sendXApiKey = fn (RequestInterface $request, callable $next): ResponseInterface => $next(
    $request->withoutHeader('Authorization')->withHeader('X-Api-Key', $apiKey)
);

$client = new Client(apiKey: $apiKey, requestOptions: ['middleware' => [$sendXApiKey]]);
```

Do not use the client's `extraHeaders` here. A request's own `extraHeaders` replace them, and each `$client->beta` endpoint that needs a beta header has its own.